Before a pipeline review, Elena asks Claude to show how far a key account's score has climbed and what the deal amount was last week.

Those earlier figures aren't available. According to the Common Room plugin's watchlist skill, scores and CRM fields come back as current values with no history, so Claude is told never to present one as old → new.

A score or intent jump, or a change in an opportunity's stage or amount, counts as a change only when a dated activity or signal in the reporting window shows it. Otherwise Claude shows the current value as context. If a dated signal records that Elena's opportunity moved stage, it can be reported with that date. If nothing dated supports it, she sees the account's current score and amount without any claim that they moved.